**Memories (Amazon Bedrock): the five operations**

Memories (Amazon Bedrock) is a beta API reference in the Claude platform docs. It covers five operations on the memories within a memory store: Create a Memory, List Memories, Retrieve a Memory, Update a Memory and Delete a Memory. Every one of these operations uses a path that begins with the same prefix, in which `{memory_store_id}` stands for the store being addressed:

```
/anthropic/v1/memory_stores/{memory_store_id}/memories
```